A 200 status on a streaming request to the Claude API's Create a Message endpoint does not rule out a later failure. Timing decides how an error shows up. A request rejected before the stream starts gets one of the endpoint's listed errors with its HTTP status, such as 400. After the stream opens, the error travels through the stream itself without a separate status. To recognize it, check for `error.details.error_code` first and fall back on `error.type` when no code is present.